Asking the customer is the way to learn the state of an application that they made to Anthropic for Enterprise Frontier Safeguards (EFS). Picture a platform on Claude Platform whose scheduled checks keep finding that `storage`, `cmek` and `human_review_exemption` aren't `active` yet. The application might have been turned down without the platform seeing any sign of it, because a decline might be missing from the user profile response.